Keying a record on control plus `attested_at` ties it to one attestation that the endpoint response shows while your store holds no activity for it, or only older ones. Keying on the control alone covers three other decision-table cases. In the Compliance API's daily Security posture check, these records fill in for whatever the stored Activity Feed activities or the response lack, and you keep them apart from real stored activities. They are called placeholders: the first key belongs to row 10 placeholders, the second to those for rows 9, 11, and 15.